Ordering explains why a Java interceptor finds a version header already on the request after an upgrade. With v2 of the Claude API Java SDK, interceptors ran first and the backend attached the default version afterward. With the major version that uses API version `2026-10-21`, the client attaches it up front and interceptors run next. The header involved is `anthropic-version`. If your interceptor overrides it, switch from `putHeader`, which now leaves two values, to `replaceHeaders`.